# Questions and Answers on Folding Subagents with the single-agent-loop-kit Plan

Anthropic's single-agent-loop-kit uses the word *fold* for turning a subagent into a skill and tools in the main agent. Its `skill/templates/PLAN.md` template records what a fold needs, what could break and what happened.

**What is taken from the existing prompts?**
The Prompt notes part gathers what the fold step will need from each prompt. It flags hard limits whose place is in tools, persona to be dropped, instructions that concern other agents, and conflicting router rules.

**How does the plan show whether the eval would catch damage?**
A break map pairs seven kinds of break with the eval tasks that would notice them: dropped handoff, lost rule, shortcut, wrong pick, unwanted write, lost thread and unhappy path. Writing "none" marks a gap to raise, and a separate column takes the gap and the task to add.

**What is a new variant measured against?**
The comparison is with the last variant that was kept. A reverted variant is skipped, though it retains its number.

**Why are variant fields blank in a fresh worklist?**
Numbers follow the order in which changes are made, so the field is left empty until a change starts.

**What is written down about a change's effects?**
Its block lists tasks that changed score, with each cause from the trace, and tasks that changed route but not score, with what the new route costs. It also covers edits to the main agent's prompt and tool list, model-free checks (unit tests, direct tool calls), and anything skipped or not measured.

**How are reruns logged?**
The entry gives the variant names, the commit that each side ran on, and each task over all reps.